**Q: I'm writing a breakout for the Claude Agent SDK workshop, and my scenario runs smoothly start to finish. That's the goal, right?**

A smooth run leaves out a step. Adding a breakout (an agent-assembly exercise) to anthropics/agent-sdk-workshop, the workshop repo for the Python Claude Agent SDK, includes designing an edge case: a scenario where the obvious move is wrong. Getting an agent to give some answer is trivial, so the exercise should reward careful prompting.

The customer-support breakout has one in case T-1050. The customer reports a duplicate charge and asks for a refund, but the account is past due, so both charges (catch-up plus current) are legitimate. A lazy prompt leads to a bad refund, while a verify-before-acting prompt leads to the correct explanation. Build a comparable trap into your own scenario.